Daniel, a data engineer, wants his labeling program to use the team's Claude Console API key from within a Claude Code session. Those sessions connect through a self-hosted Agent Proxy, and the administrator asks him which organization to allow. Daniel doesn't know where to find its identifier.

A Console organization's ID appears at platform.claude.com/settings/organization. The administrator adds that full UUID to the `SELF_HOSTED_AGENT_PROXY_EXTRA_ALLOWED_ORG_IDS` environment variable on every copy of the proxy and restarts it. Only organizations they control should be listed, as all sessions behind the proxy can send data to them.

Suppose most of Daniel's requests then succeed but one kind doesn't. Listing an organization doesn't guarantee every call: some calls made with its key can still fail. A program that depends on those calls should run outside the session.